**Model metadata in the Claude Models API**

The Models API describes the Claude models through two endpoints: `GET /v1/models`, which lists them, and `GET /v1/models/{model_id}`, which returns one. In early October 2026, both endpoints gained fields that let a program learn about a model directly.

The `line` field, added on October 1, 2026, names the model line a model belongs to. Claude Opus 4.5 and Claude Opus 4.6 both report `opus`, so an application can group them without parsing their IDs. A model that belongs to no line returns `null`.

On October 5, 2026, `capabilities.thinking.types.disabled` followed. The request setting `thinking: {type: "disabled"}` turns thinking off, and this field reports whether a given model accepts that setting.

The object `capabilities.server_tools` arrived on October 6, 2026. It reports whether each model accepts two tools: web search and code execution. One of its fields has nearly the same name as a top-level capability, and the two answer different questions.

| Question about a model | Field to read |
|---|---|
| Which line is it in? | `line` |
| Does it accept `thinking: {type: "disabled"}`? | `capabilities.thinking.types.disabled` |
| Does it accept the web search and code execution tools? | `capabilities.server_tools` |
| Does it accept the code execution tool specifically? | `capabilities.server_tools.code_execution` |
| Can code call the request's other tools? | `capabilities.code_execution` |

A developer who only wants to know whether the code execution tool can go in a request needs the nested field under `server_tools`. The top-level `capabilities.code_execution` concerns whether code can call the other tools in that request.